**Plain text from a hook endpoint never reaches Claude**

Returning plain text with a 200 status from a hook endpoint produces a non-blocking error in Claude Code, and Claude's context doesn't receive the text. Send an empty body to signal success, like a command exiting 0 silently, or send a JSON object that follows the command hooks' JSON output schema. An object that fails validation is also a non-blocking error. These rules cover 2xx responses from HTTP hooks, apart from events like `WorktreeCreate` that have their own failure contract.